A team behind a scientific literature assistant has built an internal approval screen and set aside shared storage for its customers. It is waiting for a list of approved organizations that never arrives. Earlier, Anthropic told the team that its customers apply directly.

That instruction puts the team on a different path for Enterprise Frontier Safeguards (EFS) on Claude Platform. When Anthropic has told a platform that its customers apply to Anthropic directly, the platform doesn't receive the eligibility list, and it doesn't mark customers as eligible.

Responsibilities sit with the customers on this path. Each customer must hold their own bucket and their own key, so the team's shared storage doesn't fit. Each customer also reviews their own Safety Cases. The team should drop its approval screen for EFS and follow the onboarding steps for a customer who applies to Anthropic.